**Q: Worst case for Agent Battle: the hosting platform's whole region goes down mid-session. Is there a plan B?**

There is a last-resort fallback in the host runbook for Agent Battle, Anthropic's Minecraft workshop on Claude Managed Agents. Clone the repo on any machine and run:

```bash
./host.sh
```

The script prints a new `EVENT_URL`, the address bots use to find the event server, provided this time by a quick-tunnel. Put that URL into `.env.event`, the repo file holding the event's shared settings, and push the change. Each participant then picks up the new address and restarts with:

```bash
git pull && ./setup.sh --restart
```

The runbook lists this procedure specifically for a whole platform region outage.